Every `POST` fails for a Claude organization whose compliance configuration is restricted, zero data retention being one example. That includes sending a shorter repository or plugin list for a Claude Tag Bundle with nothing new in it. The Claude Tag API, which is in beta and open only to Claude Enterprise organizations, answers these requests with status `403` and the code `compliance_configuration_restricted`. The code doesn't prove such a configuration, though, since organizations using a customer-managed encryption key (CMEK) may see it too on requests that add.